**Is there a Poptin plugin for Claude, and what is it for?**

Yes. The Claude marketplace lists a plugin named "Email Marketing & Pop Ups - Poptin" at claude.com/marketplace/plugins/poptin. Its purpose is to let you run email marketing campaigns and manage popups and forms with Poptin while working in Claude. The scope therefore has two sides. One is email: the campaigns you send to subscribers. The other is the popups and forms in your Poptin account. The marketplace page has an "Add to Claude" button, and the plugin bundles a Poptin connector together with four skills.